A browser signed in to some other Anthropic organization will take Claude Console links to that organization. Users of Claude Models on Google Cloud (Anthropic managed), including those configuring the beta Enterprise Frontier Safeguards, avoid this by entering through Google Cloud first. Visit https://console.cloud.google.com/agent-platform/claude-platform, choose the project, and choose **Anthropic managed**. The final click is **Open Claude Console**, and it should happen before you use any direct links.